On Monday a frontend developer types her team's custom review command in Claude Code and finds it gone. The testing subagent and the skills committed to the repo have vanished too, although the files are still in Git. Over the weekend, IT added this to the company's managed settings, the policy that administrators own:

```json
{
  "strictPluginOnlyCustomization": ["skills", "agents"]
}
```

That line explains both symptoms. Under `strictPluginOnlyCustomization`, skills and subagents checked into a repo don't load. The setting also stops custom slash commands from loading from `.claude/commands/` or `.claude/skills/`, whether the folder belongs to the repo or to the engineer, so copying the command into her personal folder won't bring it back.

Under this policy, teams share skills and subagents through a plugin in the approved marketplace, the one that `strictKnownMarketplaces` allows.